An open-source terminal client for Claude guesses which reasoning modes a model allows by matching patterns in its name. Each new model breaks the guess, and users file bugs about 400 errors.

The Models API reports this directly. For a given model, `capabilities.thinking.types` shows which thinking types it supports, meaning the values of `type` in the `thinking` field of a Messages API request. The client should read each key by itself rather than infer one type's support from another's.

A supported type doesn't guarantee that the request succeeds, because it can still be rejected for another reason, such as the effort level. Claude Opus 5, for example, accepts `"disabled"` at `low`, `medium`, and `high` effort and returns a 400 error at `xhigh` or `max`. The client therefore keeps its handling for 400 errors alongside the lookup.